Claude Pro comes with two billing periods to choose from: monthly and annual. The choice is made during sign-up, right after clicking "Get Pro plan" on the upgrade page (claude.ai/upgrade) and before entering payment information. Whichever period you pick also sets the renewal rhythm, since the subscription renews automatically at the end of each billing period by default.